A demand letter can waive privilege or amount to an admission simply because nobody stopped to check. Guarding against that outcome means holding off on drafting until someone has deliberately dealt with privilege, waiver, admission and the settlement-communication posture. The demand-draft skill in the claude-for-legal litigation-legal plugin is built around this refusal and says it accounts for most of the skill's value.